`lesson.json` is the common baseline for a lesson built with Anthropic's `k12-lesson-plan-creation` skill. The skill has Claude write one complete copy of it in Step 5a, after reading `references/output.md` and then `references/lesson-json.md`. Every output path makes its documents from this file. In the skill's words, it "fixes WHAT each document carries, not how a page looks."